On a train ride home, Priya, an evening-division law student who teaches high school by day, has time for a handful of Torts cards. She can't remember any command syntax and wonders whether plain words will do.

The `session` skill in the law-student plugin of Anthropic's claude-for-legal repository lists everyday phrasings as its triggers. Its description says to use it when the user says "run me 10 questions on [subject]", "do a session on [subject]" or "let's do 5 cards on [subject]". The skill is meant for a student who wants to drill a fixed number of questions and have the study plan adapt to the results. Priya's request, "let's do 5 cards on Torts", matches the third phrase: a set count, one subject, and a plan that adjusts afterward.